Server managed settings in Claude Code give admins one admin panel for configuring the whole organization. From that panel they set tool permissions, file access and MCP (Model Context Protocol) servers. No MDM, meaning mobile device management, is required to apply them. Developers can still add rules of their own, but the managed rules take precedence over those developer-added ones.